# Upgrade checklist: moving a Bedrock application from Claude Opus 5.5 to Claude Opus 5.6

Swapping `anthropic.claude-opus-5-5` for `anthropic.claude-opus-5-6` on Amazon Bedrock's `bedrock-runtime` endpoint takes more than a string edit. Work through these checks before you deploy.

**1. Look at the routing prefix.** Bedrock calls use an inference profile ID, which is a routing prefix, a period and the base model ID. Claude Opus 5.5 accepts `global`, `us`, `eu`, `jp` and `au`. Claude Opus 5.6 accepts only `global` and `us`, a limit it shares with Claude Sonnet 5.6 (`anthropic.claude-sonnet-5-6`), Claude Fable 5.1 (`anthropic.claude-fable-5-1`), Claude Fable 5 (`anthropic.claude-fable-5`) and the limited-availability Claude Mythos 5.1 (`anthropic.claude-mythos-5-1`). A call that uses `eu.anthropic.claude-opus-5-5` today has no listed `eu` counterpart for Opus 5.6.

**2. Know the retention rule.** Claude Opus 5.6 is a Covered Model, and Covered Models require 30-day data retention unless you qualify for zero data retention. Your account team can tell you whether you do. Until Anthropic or AWS confirms the account, Opus 5.6 runs only in a mode that keeps prompts and responses, such as `aws_review`.

**3. Find the current setting.** For an unconfirmed account there are two cases:

- Retention is on, perhaps because someone enabled it to use Claude Fable. Opus 5.6 prompts and responses are then retained as well. The setting covers the whole AWS account in each region where it was set, and a project can carry a setting of its own.
- Retention is off. Bedrock rejects Opus 5.6 requests. Open the model's card among AWS's Anthropic model cards and follow its instructions to enable 30-day retention.

**4. Decide whether to wait.** If you need zero data retention, keep running Claude Opus 5.5 until your AWS or Anthropic account team confirms your account.